# Which OpenTelemetry kind a Claude request span gets

The kind on the span for a request to Claude depends on which side recorded it. The Anthropic SDK gives its request span the kind `CLIENT`, while the Claude API gives its request span the kind `SERVER`. Spans that are not for a request follow a simpler rule in the SDK: all of them are `INTERNAL`. The Claude API has one more case, because its MCP client spans are `CLIENT`; any remaining API span is `INTERNAL`.